**Grouping work done while a reply streams in**

A voice kiosk at a museum streams text from Claude and converts each sentence to speech as it arrives. Its developer starts an OpenTelemetry span, a record of one operation in a trace, for every speech conversion. She expects those spans to appear underneath the Claude request, but they show up beside it.

This is how tracing in the Anthropic SDK handles streams. Any span that the application starts while reading a stream becomes a sibling of the SDK's `anthropic.messages.create` span and never its child.

To keep the pieces together, she adds a parent of her own. She starts one span, perhaps named for the visitor's question, before calling the SDK, and ends it after the read loop finishes. Because that span surrounds both the call and the loop, the request and the speech spans are grouped under it.